`CreateEnvironment`, `ListEnvironments`, `GetEnvironment`, `UpdateEnvironment`, `ArchiveEnvironment` and `DeleteEnvironment` are AWS IAM actions in the `aws-external-anthropic` namespace. On Claude Platform on AWS they authorize these Claude Managed Agents environment routes:

| Action | Route |
| --- | --- |
| `CreateEnvironment` | `POST /v1/environments` |
| `ListEnvironments` | `GET /v1/environments` |
| `GetEnvironment` | `GET /v1/environments/{id}` |
| `UpdateEnvironment` | `POST /v1/environments/{id}` |
| `ArchiveEnvironment` | `POST /v1/environments/{id}/archive` |
| `DeleteEnvironment` | `DELETE /v1/environments/{id}` |

Every environment route is recorded in CloudTrail as a Data event.